**Q: My tests cover the normal cases, but I'm sure I'm forgetting weird ones. Can Claude Code help me spot what I missed?**

Yes. To improve coverage, ask Claude Code to identify edge cases that you might have missed. Claude can analyze your code paths and suggest tests in three areas that are often overlooked: error conditions, boundary values and unexpected inputs.

You can also have Claude write the cases. For a notification service, the prompt would be:

```text
add test cases for edge conditions in the notification service
```

Once the new cases exist, check them with another prompt:

```text
run the new tests and fix any failures
```

Adapt the service name to the part of your project that you are testing.